**Fixing a skill that is past Claude Code's skill hook limit**

The skill hook limit in Claude Code v2.1.304 or later caps the hooks and matcher characters that skills from one source can register per session, and a skill past it runs without its frontmatter hooks. The fix is to declare fewer hooks or shorter matchers, either in that skill or in other skills from the same source, and then start a new session. If you can't edit those skills, ask their author for the change. Until it arrives, begin a new session and invoke the needed skill before any other skill from its source.